Claude Code's built-in sec-default mod uses two matching rules at `tool.list`, the event that sets the session's tool pool. A managed MCP server's tools are recognized by the whole name as the engine spells it, `mcp__<server>__`, and never by a fold (a comparison that lowercases names and collapses separators). A different server whose name merely begins like the organization's is therefore not mistaken for it. A plugin the organization seats, along with its own servers under the scope `mcp__plugin_<plugin>_`, is compared fold to fold, as the registration check compares. Policy may then list the plugin's id in another letter case.